Three weeks are blocked out on a podcast-production company's calendar for rewriting the client of its show-notes agent, because the team is leaving hosted Claude Managed Agents for a server that it runs itself. The rewrite isn't needed. A self-hosted Claude Managed Agents server uses the same routes, event stream, and error format as the hosted service, so the SDK works with both.

The time is better spent checking the application against three kinds of differences before the move:

- **Missing features:** cloud environments, webhook notifications, session outcomes, prebuilt skills, and Dreams are among those that a self-hosted server lacks.
- **Features that start off:** MCP servers, Git repositories, web tools, environment variable credentials, and the Files API each need a server setting.
- **Changed behavior:** for example, a session stays `running` during retries, and the `rescheduling` status never appears.